**Planning automation for Claude Platform on AWS: spin up a workspace per team, then read its rate limits. Will both steps work?**

The first step will and the second won't. Workspace create, get, list, update and archive are available on `/v1/organizations/workspaces`. Rate limit endpoints are absent from the Admin API subset that Claude Platform on AWS offers, and so are the member, invite and API key endpoints.

Apart from workspaces, that subset holds four groups:

* External keys for customer-managed encryption keys (CMEK) on `/v1/organizations/external_keys`.
* Telemetry destination endpoints.
* Get and update on `/v1/organizations/compliance_settings`, which reads and changes the Compliance API setting.
* The beta Usage and Cost Analytics endpoints, `/v1/organizations/analytics/usage` and `/v1/organizations/analytics/cost`.

Send these requests to the AWS platform's base URL with its credentials.